An administrator who wants to create, edit or remove a telemetry destination for Claude has three routes, none of which is an API key. Working in the Console means opening its OpenTelemetry settings. Working from a terminal means an admin sign-in to the ant command-line tool. The remaining option is a token with `org:admin` that belongs to a service account. Anthropic set out these three methods in its changelog entry of December 16, 2026, which restricted Console API keys to viewing and testing telemetry destinations.